A ticket reaches Noor on the identity team: an auditor trying to use Claude Desktop keeps seeing Microsoft's "You cannot access this right now" page while signing in to Claude for Government. The auditor installed a second browser months ago and made it the computer's default.

That page means a Microsoft Entra ID Conditional Access policy, an agency rule that can limit which browsers, devices, or locations may sign in, blocked the attempt. Noor starts by finding the failed sign-in in the identity provider's sign-in logs.

From there she has two routes: adjust the policy, or have the auditor sign in from a browser or device that the policy allows. The default browser matters here, because Claude Desktop opens sign-in in the computer's default browser. Changing settings in the app or the Claude for Government portal won't lift the block.